When an MCP client launches a subprocess and exchanges messages over that process's standard streams, with a newline separating one message from the next, it is using the stdio transport of the Model Context Protocol. Revision 2026-07-28 lists stdio as a standard transport alongside Streamable HTTP, which instead sends each message as an HTTP POST to a single endpoint.